**A folder or rule added mid-session blocks the display switch**

Halfway through a Claude Code session, Lena's team tooling gave the session an extra folder to work in. She then tried to go fullscreen and was refused, with `added directories a command line cannot carry intact` in parentheses.

The `/tui` command switches renderers by restarting Claude Code. Here a permission update added a directory path mid-session, and the restarted process's command line can't carry that text as the same value. Claude Code shows `Cannot switch renderers in this session` and changes nothing.

The same refusal exists for rules. When a permission update adds a rule mid-session whose text can't be carried as the same value, the reason reads `permission rules a command line cannot carry intact`. In both cases, the fix is to run `/tui fullscreen` or `/tui default` in a session started without those restrictions.